**I assumed memory stores attached to a deployment are read-only by default. Is that what I should expect when I read them through the Anthropic Terraform provider?**

No, the default goes the other way. In the `anthropic_beta_deployments` data source, a deployment's memory store resource has an `access` string, found at `items.resources.memory_store.access`, which gives the access mode for the mounted store. It has two available values, `read_write` and `read_only`, and `read_write` is the default. When the value is `read_only`, the store is mounted as a read-only filesystem. The `access` attribute itself is read-only in the data source, meaning that it reports the mode rather than setting it.